"AI dust" is the term Orly Stern Izhaki, VP of Product, AI Works Platform at monday.com, used for the company's early AI features. In an August 2026 claude.com article, Izhaki described them as automations sprinkled onto existing workflows without being embedded within them or changing the product's fundamental value proposition. The features helped users summarize text and categorize information, Izhaki said, but they weren't creating sustained usage patterns.